**Will the SDK silently switch models on me when a request is declined?**

*I need to know which model answers each request. I heard the Anthropic SDK reroutes refusals to some other model behind the scenes, which worries me.*

The SDK's refusal-fallback middleware does that only if you ask for it. The SDK includes this middleware, but it runs only if you register it on your side. After registration, a request sent through `client.beta.messages` (the Python spelling) that comes back declined, with `stop_reason: "refusal"`, is automatically sent again to a fallback model. Streaming is an exception: on a streaming request the middleware can pass the refusal to your code with no second attempt, even when a fallback model remains. Leave the middleware unregistered and it resends nothing.